Anyone searching the transcripts or review role definition for S3 and KMS grants will not find them there. In the Enterprise Frontier Safeguards (EFS) CloudFormation template for a customer-held bucket on Claude Platform, those two roles get their permissions from separate resources of type `AWS::IAM::RolePolicy`, each pointing at its role and carrying the bucket name in its policy name. Transcript grants live in `anthropic-efs-transcripts-${BucketName}`, created by `TranscriptsRolePolicy`. Review grants live in `anthropic-efs-review-${BucketName}`, created by `ReviewRolePolicy`:

```yaml
ReviewRolePolicy:
  Type: AWS::IAM::RolePolicy
  Properties:
    RoleName:
      Ref: ReviewRole
    PolicyName:
      Fn::Sub: "anthropic-efs-review-${BucketName}"
```